# Questions about member data with the Enterprise Admin Console

These answers apply to Claude Desktop managed through the Enterprise Admin Console, where Anthropic holds the user list and saved settings while prompts go to the organization's inference provider.

**Nobody in our organization has contacted support. Does Anthropic's support vendor know about us?**
Yes. Creating the organization causes Anthropic to send the vendor a record, and some later events, such as a person accepting an invitation, cause another. The record has details such as the organization's ID, name, plan, and creation time, plus a count of members and pending invitations. Anthropic stores it as well.

**Can the vendor learn about an individual member?**
It can. The claude.ai page loads the vendor's chat script when a person opens the user menu. The vendor then receives details such as that person's name, email address, account ID, role, and organization memberships, even when no support message is sent.

**What happens to a support message sent from claude.ai?**
Anthropic keeps the conversation, and so does the vendor, whether an administrator or a user wrote it. Sender details (name, email address, account ID, role) and organization details such as name and plan can be part of it.

**Is Claude Desktop telemetry on from the start?**
Both kinds are: essential telemetry (crash and error reports) and non-essential telemetry (product analytics). They stay on until an administrator turns them off on the **Telemetry & updates** page. In Claude Desktop 20.3155.0 or later, the organization's data terms can also turn off essential telemetry. The usual telemetry categories, keys, and egress hosts are unchanged.

**Is telemetry tied to a person?**
Product analytics are attributed to the signed-in user's Claude account and to the organization. Crash reports are attributed to the organization. The app does this automatically.